The Claude API setting that disables thinking is not supported uniformly across models. Some models accept a setting that turns thinking off entirely, or one that turns off only up-front thinking (the reasoning that precedes a reply's first visible output), and they accept it at some effort levels. Other models reject it. Effort is the separate control over how many tokens the model spends, so support depends on both the model and the effort level in use.